**Checking where a TRES Finance organization gets its prices**

A full answer about pricing configuration in TRES Finance has three parts: the default pricing source (`pricingApiSource`), overrides for individual assets if any exist (`pricingApiSourcePerAsset`), and pegged stablecoins (`peggedStableCoinsToFiat`). One query in the TRES MCP GraphQL API returns them together:

```graphql
admin { organizationSettings { pricingApiSource peggedStableCoinsToFiat { assetName currency } pricingApiSourcePerAsset { assetName pricingApiSource } } }
```

Claude is directed to run it and present those three parts by tres-settings-management, a skill in the TRES Finance plugin for Claude Code.